**Blocking one MCP server without losing its `__v2` neighbor**

A Claude Code session might have two MCP servers, `reports` and `reports__v2`, and you want a subagent to keep the second while losing the first. A server-wide block won't do it, because every `reports__v2` tool name shares the prefix `mcp__reports__`. Either of these lines removes the tools of both servers:

```yaml
disallowedTools: mcp__reports
```

```yaml
disallowedTools: mcp__reports__*
```

List the `reports` tools one by one in `disallowedTools` instead, using full tool names such as `mcp__reports__run_query`.